A developer running a recipe chatbot on Claude Haiku 4.5 through the Claude API wrote a helper that deletes old reasoning from the conversation history each time the cook asks a new question. She wanted stale reasoning to stop filling the context window.

That helper is unnecessary. Thinking blocks, the parts of a response that hold Claude's reasoning, can be sent back as they are, and the model determines which ones stay. By default, Claude Haiku 4.5 keeps only the thinking of the turn in progress. Once a request adds a user message that isn't a tool result, such as "Can I swap butter for oil?", every earlier thinking block is removed from the context. Those stripped blocks take no space in the context window and aren't billed. If she later wants a different default, thinking block clearing can change it in either direction.